**Q: When a customer only haggles on price, does Claude go back into CAD and work out the hours all over again?**

A: No. In the Claude for Manufacturing `quote-build` skill, a price counter (a customer coming back on price) never reopens CAD and never re-runs the hours step, because nothing about the part changed. Claude works instead from the stored operation record, which is defined in the skill's `hours-ladder.md` reference under *The operation record*. That record holds the rung, path, setup and run for each operation as it was priced. A price counter re-prices from the record. A quantity change draws on it as well: setup is re-amortized from the record, meaning it is spread across the new quantity.